An architect at an industrial software company maintains a large C++ codebase and is about to start a new service. One teammate wants to stay with C++ out of habit, and another wants to rewrite everything.

Anthropic's "Preparing your security program for AI-accelerated offense" takes neither side fully. It recommends preferring memory-safe languages for new code, because a large share of severe vulnerabilities are memory-safety bugs that do not occur in Rust, Go, or managed runtimes. Existing C/C++ code does not need to be rewritten, Anthropic says, though it adds that AI-assisted rewrites are increasingly viable. New C/C++ code should require a justification.

So the old codebase can stay, and the teammate who wants C++ for the new service has to make the case. For planning, Anthropic notes that CISA, the NSA and the NCSC have published useful roadmaps.